A mobile driver's license stored on a phone cannot be used to confirm a Claude user's identity, and neither can any other digital or mobile ID. The same holds for a scan, screenshot, photocopy, or photo of a photo, and for a temporary paper ID. Student IDs, employee badges, library cards, and bank cards are out because no government issued them. All of these are unacceptable documents for Anthropic's identity verification on Claude.